`organization_requires_own_api_key` shares its remedy with another 403 from Claude Compliance API deletes in the new projects experience. For this error code, resend with a Compliance Access Key that covers only the project's organization. The other response has no error code, and its message begins `Your API key can delete this kind of`. It means that the key deletes only in its own organization, which does not hold the project. Resending with a key that covers only the project's organization fixes it too.